The `errored` result with an `invalid_request_error` is how a Claude API message batch reports a request that was marked for a Linked billing customer to pay. Linked billing is the beta Claude Platform OAuth feature that charges usage to a customer's Claude organization, and Message Batches can't use it. The refusal is confined to the marked request. Everything else in the batch runs as usual, so one wrongly marked entry doesn't cost you the other results.